**Claude Pro and the terms that apply to it**

Claude Pro is a subscription to one of Anthropic's consumer services. As a consumer offering, it falls under Anthropic's Consumer Terms of Service. When Anthropic updated those terms effective May 1, 2024, it named Claude Pro as its example of a consumer service, in the context of paying for and managing a subscription that was purchased via an app.